Knowing which accounts are in market right now is the stated purpose of a set of signals available to Claude users. The set consists of executive-change scoops, hiring trends, funding events and buying intent signals. ZoomInfo makes this claim in its Claude marketplace listing, and the ZoomInfo connector is what brings those signals up in a conversation.